A read-only credential in a Bundle may already cover a host that a request's `allowed_hosts` also covers. The Claude API beta answers that overlap with a 409 status and points to the read-only credential through a `credential_id` string, whose value begins with `apc_`. The error code is `credential_host_in_use`, and the details are typed `BetaCredentialHostInUseErrorDetails`.